After a data-pipeline repair agent began letting its main model consult a stronger one, the team's cost tracker started reporting less than the real spend. The tracker reads only the top-level `usage` totals from each Claude API response.

The agent uses the advisor tool, a beta feature in which an executor model runs the loop and calls an advisor model on demand. When the advisor tool or compaction is enabled on a request, some tokens are reported only in `usage.iterations` and are missing from the top-level totals.

The fix is to sum cost over `usage.iterations` in place of those totals. Entries of the `advisor_message` kind are priced at the advisor model's rates. With Claude Sonnet 5.5 as executor and Claude Opus 5.5 as advisor, for example, those entries take Claude Opus 5.5's prices.